If users on one of a company's email domains have no single sign-on (SSO) sign-in for Claude, one possible cause under centralized management (beta, Enterprise plans) is that the domain isn't routed to any identity provider. Sign-in follows the provider selected for each domain, and split domains allow more than one. Two parent organizations cannot hold the same verified domain, while all child organizations of a single parent share its domains. Parent owners and admins find these verified domains on the Domains page at admin.claude.com.